**Design note: Bundle drift under Claude Tag read-only mode**

**Context.** Our pipeline configures Claude Tag through the Claude Tag API. The API is a beta feature with the header `experimental-claude-tag-2026-10-21`, and only Claude Enterprise organizations can use it. An owner has enabled read-only mode, the organization setting that makes claude.ai and Slack reject most manual changes.

**What the mode handles.** Claude Tag Bundles give Claude access to resources such as repositories. With the mode on, a person can neither attach a Bundle nor detach one.

**What it leaves open.** The mode has exceptions, and one of them is that people may still edit what is inside a Bundle. Because some Bundle changes go through, a person can broaden Claude's access even though the set of attachments is protected from manual edits.

**Decision.** The pipeline will compare each Bundle with what it set, across four kinds of content:

- Repositories
- Plugins
- Credentials
- Domains

**Known limit.** This comparison detects some of the permitted Bundle changes. We should not treat it as detecting all of them.

**Effect on existing calls.** None is expected. The setting's label in claude.ai reads **API / Terraform read-only mode**, but it targets people. All endpoints answer identically in either state, so the pipeline needs no separate logic for when the mode is on.